The Delegation-Diligence loop guides responsible choices about when and how to use AI. It pairs two of the four competencies in the 4D Framework (Delegation, Description, Discernment and Diligence), the foundation of AI Fluency taught in the Claude Academy course "AI Fluency for small businesses". The remaining two competencies form a separate loop, Description-Discernment, which is concerned with the quality of outputs.